Java backend, Go tooling, one shared worry: a board-game rules assistant sends very long rulebook text to Claude, and the team's observability platform caps the size of what it will take in. When you add a telemetry destination (the endpoint where the Claude API sends OpenTelemetry spans) through the Admin API, set `traces.max_content_bytes` to a value that your observability platform accepts. The value is a number of bytes, not megabytes. Spelling depends on the SDK language: C# and Go use `Traces.MaxContentBytes`, while Java and PHP use `traces.maxContentBytes`. The Go tooling therefore writes `Traces.MaxContentBytes` and the Java service writes `traces.maxContentBytes`. The Claude Console offers a **Maximum content size in MB** field instead, shown under **Advanced** when **Span content** is **Full content**. The API request needs admin credentials.